**Zoom Meeting SDK credential errors 1002, 1019, 3023 and 3024**

Error 1002 in the Zoom Meeting SDK's general error codes is a wrong user password, so the password should be checked. Error 1019 means that web login was locked after 6 failed attempts, and reactivating it requires contacting support. Error 3023 is an SDK authentication failure caused by an invalid SDK key or secret, which calls for checking the credentials. Error 3024 means that the account does not support using the SDK, and the license type should be verified. The partner-built Zoom plugin's Windows troubleshooting guide for v6.7.2.26830 lists all four.